A homework platform's lesson-building agent crashed with a missing-key error after the team changed which stronger model guides it. The parser had assumed the guidance always arrives as readable text. The agent uses the advisor tool in the Claude Messages API (beta header `advisor-tool-2026-03-01`), where a successful call has two possible shapes depending on the advisor model. The `content.type` field of the `advisor_tool_result` block says which one arrived.

With `claude-opus-4-8`, the content is plaintext in `text`:

```json
{"type": "advisor_result", "text": "Use a channel-based coordination pattern..."}
```

With `claude-opus-5-6`, it is encrypted in `encrypted_content`:

```json
{"type": "advisor_redacted_result", "encrypted_content": "EqQBCkYIBRgCIiQ5..."}
```

The fix is to check `content.type` first, then read `text` only for `advisor_result`. An `advisor_redacted_result` is still a success: the executor, the model building the lesson, can read that advice even though the application can't.